**Worried about our upgrade. Under Claude Opus 5 we freely trimmed old messages. Will Claude Fable 5.1 reject that inherited reasoning on day one?**

No, and the upgrade itself needs no client work. On the Claude API, Claude Fable 5.1 reads thinking blocks from Claude Opus 5, keeps them, and returns `input_transformations` as `[]`.

Claude Fable 5.1 runs a prefix check, which compares the conversation before a thinking block against a record tied to that block. Claude Opus 5's blocks carry no conversation record for it to compare, so an edit made before one of them does not invalidate it.

The risk begins afterward. Only turns that Claude Fable 5.1 produces from then on can break, so trimming messages that come before one of its own blocks is what can fail the check.